**Analytics, workspace and error additions in Anthropic Ruby SDK 2.18.0**

Anthropic Ruby SDK 2.18.0, released on 2026-12-07, included four smaller API additions. `plugin_id` was added to organization skills analytics. `user_profile_ids` became a filter for listing workspaces. `storage_capacity_reached` was added as an error code on workspaces. The eligibility list methods of the beta user profiles resource (list, retrieve and download) received typed errors.